**I keep mixing up the EU AI Act middleman roles, especially the ones that deal with non-EU companies. How does the ai-governance-legal onboarding tell them apart?**

Its cold-start-interview skill describes three such roles. An importer brings an AI system into the EU from a provider established outside the EU. A distributor makes an AI system available on the EU market without being the provider or the importer. An authorized representative is established in the EU and acts on behalf of a non-EU provider.

Two of the three are defined by their link to a provider outside the EU: the importer brings the system in, and the authorized representative acts for that provider. The distributor is defined partly by exclusion, since it makes the system available while holding neither the provider nor the importer role.